Beatriz is writing the shutdown code for a Zoom meeting recorder. Her draft treats every ending in the same way: log the number, close the connection and move on. A reviewer asks whether any ending requires something more.

One does. Zoom RTMS, which sends meeting media from a server to a client, explains why a stream ended with the `RTMS_STOP_REASON` enum. Value 8 is `STOP_BC_STREAM_REVOKED`, and it means the stream was revoked. The RTMS data types reference in the Zoom plugin for Claude (anthropics/knowledge-work-plugins) attaches a warning to it, describing it as "Stream revoked (delete assets!)".

Beatriz therefore adds a separate branch for stop reason 8 that deletes the assets. She also takes care not to confuse it with its neighbor, value 7, `STOP_BC_STREAM_CANCELED`, which is described only as "Stream canceled" and carries no such warning.